Dagster+ MCP, the Claude marketplace plugin for investigating and acting on a Dagster+ deployment, has five tools concerned with runs and launching work:

```
get_run
get_run_logs
get_run_alert_notifications
launch_asset_run
launch_job_run
```

Three of the names begin with `get_run`, and two begin with `launch_`, one naming an asset run and the other a job run. They are part of the 24 tools on the plugin's listing.